A developer tests a bug-fixing agent built on the Claude API and gets near-perfect scores. Two things turn up on inspection. The file of correct answers sits in a folder the agent can read, and those answers were originally written by one of the two models being compared.

Both are high-severity eval flaws. The first is reachable ground truth: the system under test can get at the correct answers. The second is gold derived from a model under comparison, where "gold" means the reference answers used for grading. Each is likely to make the numbers actively misleading, since one can reward finding the key and the other can favour the model that wrote it.

When reporting an audit of this eval, the developer lists both at the top, ahead of issues that only add noise or limit generality, and cites the folder path and the answers' origin.